Having absorbed one specialist into his main agent, a solo developer wants to know how a sample migration carries on from there and whether closely tied specialists move together.

The support-desk example plan in Anthropic's single-agent-loop-kit repository, from an audit dated 2026-10-08, listed three more changes after the `returns` fold. A fold moves a subagent's work into the main agent, and each change is a numbered variant compared with the last variant that was kept.

- `v2` folds `orders` and `shipping` together in one change. Both are thin and read-only, with 3 tools in total.
- `v3` folds `account`.
- `v4` calls `diagnostics` as a tool with a structured result.

The audit's evidence explains the pairing: `orders` ran right before `shipping` in 96 of 96 shipping traces. Diagnostics read about 31k tokens per call to return a five-sentence answer.